**Host order after rerunning MCP tunnel setup on Docker Compose**

The steps that follow a setup rerun on a Docker Compose Claude Enterprise MCP tunnel, done to correct a domain or ID, have a fixed order. Apply the change on the first host. Next, correct `.env` on each host that was added from it, storing a connect token there if the ID is new. Last, copy the new certificate to those added hosts, which applies the change on them. Research preview tunnels need release 3.0.0 or later for this procedure.